A recruiter asks Claude to adapt a plugin to his agency's tools and gets back a short refusal: "Customizing plugins is currently only available in the desktop app's Cowork mode." He wonders what went wrong.

That sentence is prescribed by cowork-plugin-customizer, a skill in the cowork-plugin-management plugin of Anthropic's knowledge-work-plugins repository. The skill requires the Cowork desktop app environment, with access to two mounted plugin directories: `mnt/.local-plugins` and `mnt/.plugins`. It begins by searching those directories for the plugin's source files. When the plugin directory can't be found, the skill treats a remote container as the likely explanation, and it instructs Claude to abort and give the user that message.

To get the customization done, the recruiter should repeat the request in the desktop app's Cowork mode, where the mounted directories are available.